# Comparing the user and workspace variants in anthropic_effective_spend_limits

In the Anthropic Terraform provider, which is in public beta, the `anthropic_effective_spend_limits` data source reports members' effective spend limits as rows in a read-only list called `items`. Each row includes the read-only attributes `scope` and `source`. Both nest the same seven variants, meaning named attribute blocks: `user`, `workspace`, `organization`, `organization_service`, `rbac_group`, `seat_tier` and `usage_tier`. No variant appears under one attribute and is missing from the other.

The `user` and `workspace` variants have a parallel shape. Each contains exactly one attribute, a read-only String holding a tagged ID.

| Variant | Nested attribute | Type | What it identifies |
|---|---|---|---|
| `user` | `user_id` | String, read-only | The member the spend limit applies to |
| `workspace` | `workspace_id` | String, read-only | The workspace the spend limit applies to |

The table holds equally for `items.scope` and `items.source`. A member's tagged ID is found at `items.scope.user.user_id` or `items.source.user.user_id`, and the schema describes both as "Tagged ID of the member the spend limit applies to." A workspace's tagged ID is found at `items.scope.workspace.workspace_id` or `items.source.workspace.workspace_id`, both described as "Tagged ID of the workspace the spend limit applies to."

The two variants differ in how they relate to other parts of the data source. The row attribute `auto_raise` is `null` unless `source` is the member's own per-user limit (type `user`) and that limit has an automatic raise. The optional `user_ids` argument restricts the report to particular members by tagged user ID (`user_...`), accepts at most 100 entries, and matches nothing when the list is empty.